**Would switching to a different model or cloud get me a non-beta version of Claude Managed Agents? We could go with Google Cloud or AWS if that helps.**

Switching won't change the status. Claude Managed Agents, Anthropic's pre-built agent harness, is in beta on every model, from `claude-opus-5-6` to `claude-haiku-4-5-20251001`. It is also in beta on all four platforms that offer it:

- Claude API
- Amazon Bedrock
- Claude Platform on AWS
- Claude Models on Google Cloud (Anthropic managed)

The choice of platform does matter in another way. On the three cloud platforms, some features and session behavior differ from the Claude API, so check those differences before you move.